A solutions consultant is writing an inventory of a sales-agent plugin for his client. He has already recorded the tools for agents, channels, leads, conversations and data fields, which gives him 14, but the total should be 21. He needs the remaining names spelled exactly.

The Spara plugin in the Claude Marketplace has seven more tools: `analyze`, `askQuestion`, `getPage`, `searchDocumentation`, `list_product_demo_features`, `list_voices` and `submit_feedback`. Adding these to his 14 completes the count of 21. Spelling needs care, because the naming style is mixed: `askQuestion`, `getPage` and `searchDocumentation` use camel case, `list_product_demo_features`, `list_voices` and `submit_feedback` use underscores, and `analyze` is a single word. He can confirm each one in the Tools list at claude.com/marketplace/plugins/spara.